Wrong activations, clashes between instruction sets, and badly written guidance can each make a Claude agent perform worse than it did before. All three problems can arrive with a newly installed Agent Skill, a folder of instructions and files that Claude uses for a workflow. The safeguard for an organization is a rule that no Skill goes to production until it has been evaluated.